**GitHub option in project knowledge**

The **GitHub** option in a private Claude project adds repository files and folders to the project's knowledge through Claude's GitHub integration.

1. Open the project and select **+** in its project knowledge section.
2. Select **GitHub**. If your GitHub account isn't connected to Claude yet, you're sent to GitHub to sign in first.
3. Search the repositories you have access to, or paste a repository URL.
4. Use the file browser to select files and folders.
5. Select **Add files**.